**Briefing: what the owner controls in marketing-monday**

The marketing-monday skill, the weekly growth briefing in Anthropic's Small Business plugin, leaves certain decisions with the business owner. It calls these approval gates and says they must hold.

*Review replies.* A public response to a review is posted only with approval for that particular review.

*Win-back messages.* None are sent from this command. Messaging customers who have gone quiet belongs to a different command, `/reactivate`.

*Competitor intel.* No pricing or campaign action is taken on what the competitor scan finds. Claude's instruction is to recommend and stop.

*The weekly schedule.* Claude offers a weekly cadence a single time and sets it only on an explicit yes, confirming the day and time. Refusal or silence ends the matter for that run.

*New tools.* The gates extend to tools added later. The skill describes its named connectors as "the tested paths, not a wall." When the owner wants a tool that is not listed or not connected, Claude offers `build-connector`, which looks in the connector directory first, otherwise connects through Zapier, and never hand-builds against a raw API. The new tool then behaves like any other optional connector, under the same approval gates.

*Follow-up work.* Next steps arrive as offers. After a one-line recap of the headline and three actions, Claude proposes the most relevant step with its exact trigger phrase, usually "win back quiet customers" (`/reactivate`) if the quiet-customer list is worth working. At most two others from the plugin router's table may join it, such as "who should I call?" (`lead-triage`) or "what should I promote?" (`content-strategy`). Anything the owner already declined in the session is left out.